A restaurant booking bot lets Claude fill in a reservation call with a date, a time, and a party size, and the backend executes the call as soon as a response arrives. The developer never inspects why the response ended, trusting strict tool use to hold the call to its schema.

On Claude Opus 5.6 the backend needs one more check. In rare cases a response doesn't match the schema, and it can then carry `stop_reason: "schema_enforcement_failed"`. Claude Opus 5.5 doesn't return this value, so code written for that model may have no branch for it. The stop reason applies to both strict tool use and structured outputs. Amazon Bedrock returns an error instead.

The bot should read the stop reason before running the strict tool call and handle the failure rather than book the table. Code that parses JSON from structured outputs needs the same check before parsing.